**Effort levels as a grid: Bradley Axen's view**

Effort levels, the settings such as low, medium, high and xhigh at which a model can run, are not a spectrum to walk along in the view of Bradley Axen, Block's Head of AI Capabilities. He said in October 2026 that a model at xhigh effort almost feels like a different model from the same one at medium, and that Claude Fable 5 on low "might just be better than another model on xhigh." He therefore treats the choice as a bigger grid to optimize against. For every use case it benchmarks, Block checks every effort level of every model.